A Jira Cloud search with several conditions needs a way to join them and a way to arrange the results. Joining is done with the logical keywords `AND`, `OR` and `NOT`, with parentheses available as well. Arranging is done by naming one or more comma-separated fields, with an optional `ASC` or `DESC` direction, after `ORDER BY`. Both belong to JQL, the Jira query syntax, as described by the jira-api skill in Anthropic's `claude-tag-plugins` repository.

```
project = PROJ AND (assignee = currentUser() OR reporter = currentUser())
ORDER BY priority DESC, updated
```